# Worked Example: A Faster WPF Frame Conversion for the Zoom Video SDK

The Zoom plugin, a partner-built plugin in the anthropics/knowledge-work-plugins repository, includes a UI Integration Guide for the Zoom Video SDK on Windows. Its production quality review found that the WPF sample turned each `Bitmap` into a `BitmapSource`, the image type used in the WPF rendering path, by encoding it as PNG through a `MemoryStream`. The guide recommends `System.Windows.Interop.Imaging.CreateBitmapSourceFromHBitmap` as a faster alternative:

```csharp
// Faster alternative to MemoryStream PNG encoding
[DllImport("gdi32.dll")]
private static extern bool DeleteObject(IntPtr hObject);

private BitmapSource ConvertBitmapToBitmapSource(Bitmap bitmap)
{
    if (bitmap == null) return null;
    
    IntPtr hBitmap = bitmap.GetHbitmap();
    try
    {
        var source = System.Windows.Interop.Imaging.CreateBitmapSourceFromHBitmap(
            hBitmap,
            IntPtr.Zero,
            Int32Rect.Empty,
            BitmapSizeOptions.FromEmptyOptions());
        source.Freeze();
        return source;
    }
    finally
    {
        DeleteObject(hBitmap);  // Prevent GDI handle leak
    }
}
```

A null bitmap produces a null result straight away. Otherwise `bitmap.GetHbitmap()` supplies a handle, which goes to `CreateBitmapSourceFromHBitmap` together with `IntPtr.Zero`, `Int32Rect.Empty` and `BitmapSizeOptions.FromEmptyOptions()`. The method then calls `source.Freeze()`, which gives cross-thread safety in WPF, and hands back the frozen `BitmapSource`.

The `finally` block releases the handle. `DeleteObject`, imported from `gdi32.dll` through the `DllImport` declaration at the top, frees the handle obtained from `GetHbitmap()` so that the conversion does not leak a GDI handle. Placing the call in `finally` means it runs whether the conversion returns normally or throws.

Two items from the guide's production checklist concern the frames that this method produces. All UI updates should be marshaled to the main thread, and video should be throttled at 30fps to prevent the UI from locking.